**Q: We call `fetchUI` first and hook up our listeners afterward in our Zoom Contact Center native integration. That order is fine, isn't it? The service isn't responding.**

That order is backwards. The Zoom plugin, a partner-built Claude plugin in anthropics/knowledge-work-plugins, says in its Contact Center troubleshooting guide to register listeners before `fetchUI`, and it names listeners or delegates attached after service start as a likely cause of an unresponsive native service. That is the third of its checks. The first is to move SDK initialization earlier in the app lifecycle. The second is to validate the item/channel pairing, because an `entryId` versus `apiKey` mismatch is also a likely cause.